**Does a custom compaction summary see earlier thinking?**

A developer who supplies a summarization prompt for Claude API server-side compaction should know whether the summarizer reads Claude's earlier reasoning. For models with preserved thinking, for example Claude Opus 5.5 or Claude Mythos 5.1, the answer splits two ways. On-demand compaction (beta `compact-2026-09-04`, subject to model and platform availability) reads that thinking in every case. Threshold compaction leaves it out when a custom prompt is given. Preserved thinking is the check that ties each thinking block to its original conversation, and the custom prompt is passed in the `instructions` parameter.